**I gave Claude Sonnet 5.5 a crop tool for technical drawings and accuracy didn't budge. We run `low` effort. What am I missing?**

The effort level. Effort is the main control for how much Claude Sonnet 5.5 thinks, and on technical drawings the image tools (cropping, zooming, or running code on the image) help only from `high` effort upward. At `low` or `medium` they don't bring the improvement. The gains are largest at `xhigh` and `max`.

Keep the tool, raise effort to at least `high`, and rerun your evals. Dense charts behave differently: there the same tools help Claude Sonnet 5.5 at every effort level.